**Q: There are lots of folders under skills/ in the Zoom Plugin. I take it the workflow skills are where you enter, and the product folders are background material?**

That matches how the plugin describes itself. The `AGENTS.md` file of the Zoom Plugin, in partner-built/zoom-plugin of the anthropics/knowledge-work-plugins repository, states: "Workflow skills are the front door; product-specific folders under `skills/` are supporting references." A task begins with a workflow, and the plugin's primary entry skills include `skills/start/SKILL.md`, `skills/build-zoom-bot/SKILL.md` and `skills/debug-zoom/SKILL.md`. The product-specific folders share the same `skills/` directory but play a supporting role, holding the deep reference material on individual Zoom products.